**Making the sample weather server your own**

A fresh copy of the sample TypeScript Model Context Protocol (MCP) server `weather-server-typescript` is named `mcp-quickstart-ts`, has version `1.0.0` and an empty description. A publisher who uses it to practice with the MCP Registry, which is in preview, swaps in personal details, ending with values like these:

```json
{
  "name": "@my-username/mcp-weather-server",
  "version": "1.0.1",
  "repository": {
    "type": "git",
    "url": "https://github.com/my-username/mcp-weather-server.git"
  },
  "description": "An MCP server for weather information."
}
```

All four fields, shown here without the unchanged ones, belong in the project's `package.json`.